**Access tokens for the EFS data controls API**

Calls to the data controls API, the beta API that updates an end customer's key and bucket settings for Enterprise Frontier Safeguards (EFS, beta) on Claude Models on Google Cloud (Google managed), carry an access token. The token belongs to either a user or a service account, and that identity must have the admin role in the Anthropic organization of the platform, the company serving Claude to the end customer. When the calls come back with a 404 error, the platform takes the problem to its Anthropic account team.